Does switching the model behind a Claude agent risk losing its session traces? It does not, provided the platform is the Claude API, Claude Platform on AWS, or Claude Models on Google Cloud (Anthropic managed). On those three, coverage is listed for all models. The traces in question record agent turns and model requests as spans, each span being one step, and they come from OpenTelemetry tracing of Managed Agents.